Trace context can reach your MCP server for a request that produces no Claude API span at all. This happens when the caller's `traceparent` header has its sampled flag off. The Claude API skips its own OpenTelemetry spans for such a request, yet forwards the `traceparent` to the connected MCP server without changing the flag. Whether the server records spans for the call is then a choice it can base on that preserved sampled flag.